**Got "You synced recently" when refreshing our plugin marketplace. What now?**

Wait, then try again. In claude.ai organization settings on a Team or Enterprise plan, **You synced recently** can appear when an Owner re-syncs a marketplace, the Git repository that lists the organization's plugins. The message states a number of seconds. Let that time pass, reopen the menu in the marketplace's row, and select **Re-sync** once more, or **Check for updates** if your menu uses that label. Do retry instead of leaving it, because marketplaces don't sync on a schedule. Otherwise the next sync comes only from a push to the default branch with **Sync automatically** on.